A veterinary clinic chain's developer counts leftovers after a batch cleanup on Claude Enterprise. Forty conversations are gone, but a kennel-booking widget that Claude built in one of them survives, as does a second item that a receptionist made by sharing content from another.

Both are code artifacts, and the Compliance API's Delete chat endpoint doesn't touch them. It removes the chat, its messages, and files attached to those messages. Code artifacts stay whether Claude created them in the chat or a user created them by sharing the chat's content.

The endpoint for these is Delete code artifact. The cleanup job needs a second pass that calls it for each unwanted artifact, separately from the chat deletes. Every successful Compliance API delete is permanent, so the clinics should confirm that nobody still uses the widget.